An advisor notices that a widowed client's file holds a power of attorney, a will and a healthcare directive, and assumes the paperwork is in order. Her colleague asks whether anyone has checked that they were ever signed.

The estate-and-tax-brief skill in Anthropic's Claude for Financial Advisors plugin builds that check into Step 2. For each key estate document (will, trust agreements, powers of attorney, healthcare directives), Claude reports whether it is actually signed and executed, not merely on file. Each status is taken from the document inventory as the estate platform, for example Wealth.com, reports it. The skill forbids inferring execution status from the document's type or from the fact that it appears in the file, so an uploaded will is not treated as a signed will unless the inventory says so.